**Making a Claude Tag allow entry cover all methods and all ports**

*I'd like one entry that's wide open for a single host. What's the wildcard for methods, paths and ports?*

`null` is the wildcard for two of the three. In a domain entry of the Claude Tag API (beta, Claude Enterprise organizations only), sending `null` for `methods` matches every method, and sending it for `path_patterns` matches every path. Ports are the exception: an allow entry's `ports` must be a list.

```json
{
  "match": {
    "hosts": ["example.com"],
    "ports": [443],
    "methods": null,
    "path_patterns": null
  },
  "action": {"type": "allow"}
}
```

Setting `ports` to `null` is for block entries, where it makes the entry match every port.